**My understanding is that Claude connects to my MCP server and runs the tools itself. Correct?**

No, the work is split between two parties. In the Model Context Protocol (MCP) tool-calling flow, Claude makes the decision: it looks at the available tools and chooses which one or ones to use for the question. The client carries out that decision, executing the chosen tools through the MCP server. Afterward the results are sent back to Claude so that it can write a reply.

Take a weather server with a `get_alerts` tool, connected to Claude for Desktop. When you ask about active alerts in Texas, Claude is the one that selects `get_alerts`, and the client is the one that runs it through your server.